**Q: We built /on-brand in Claude Cowork, but only design uses it and we're still correcting everyone else's work afterward. What are we missing?**

Share the skill workspace-wide. The /on-brand skill, built from your brand docs, carries your tokens, your type scale, your voice rules and your refusal list, meaning the off-brand patterns it declines to produce. Once it is shared across the workspace, marketing, product, sales and support all generate from that same system. The rules then apply while people create content, so the design team no longer has to act as the brand police after the work is done.